**Recording that a STEP file was only read as text**

A customer's STEP file can be read as text when no CAD tool is used, and the estimate has to say that this reading is unverified. In Anthropic's claude-for-manufacturing plugin, the geometry estimate contract records it through the integrity detail `"STEP read as text without CAD (unverified)"`. The integrity result is `not_applicable`, `cad_backend` is `none`, and `origin` is `customer_step`. Since no drawing exists, `drawing_revision_priced_to` is null. Together these values describe a path C1 estimate (`geometry_path: C1`) made without CAD.